# Reference card: per-message effort

**Purpose and status.** This Claude Messages API feature sets a new effort level for later turns of a conversation. It is in beta.

**Request requirements**

- `messages` gains an entry with `role: "system"`, empty `content` and the level in `output_config.effort`.
- The beta header is `mid-conversation-output-config-2026-07-01`.
- The top-level effort value does not change.

**Models.** The supported IDs are `claude-fable-5-2`, `claude-mythos-5-2`, `claude-fable-5-1`, `claude-mythos-5-1`, `claude-opus-5-6`, `claude-opus-5-5`, `claude-opus-5`, `claude-sonnet-5-6`, `claude-sonnet-5-5` and `claude-haiku-5-5`.

**Platforms.** The beta is offered on the Claude API, Claude Platform on AWS, Microsoft Foundry, Amazon Bedrock, Amazon Bedrock (`bedrock-runtime`) and both the Anthropic managed and Google managed forms of Claude Models on Google Cloud. Some platforms support only part of the model list. Claude Platform on AWS, for example, does not list Claude Mythos 5.2 or Claude Mythos 5.1.

**Tool loops.** A new level begins only at a `user` turn with new input. Turns that carry nothing but `tool_result` blocks don't qualify, so a pending level stays pending through them.

**Neighboring system messages.** When the effort-only message is adjacent to a `system` message that has content, the placement rules for mid-conversation system messages bind both of them.

**Claude Sonnet 5.5 and thinking.** Pairing an effort change with `thinking: {"type": "between_tools"}` on this model yields a 400 error stating that effort cannot change when thinking is disabled. Send `thinking: {"type": "adaptive"}` or omit the `thinking` field to let effort vary.